On a whiteboard, the lead of a property-maintenance app sketches four moments in a landlord's use of its agent: signing up, connecting a chat workspace, getting a renewed token, and closing the account. She wants to know which call matches each moment.

Claude Managed Agents handles these with a vault, which holds credentials for the MCP servers that an agent declares and which sessions attach through `VaultIDs`. The Go SDK has one beta method for each step:

- At signup, `client.Beta.Vaults.New` creates the vault.
- When the workspace is connected, `client.Beta.Vaults.Credentials.New` adds a credential to it.
- After a token refresh, `client.Beta.Vaults.Credentials.Update` rotates that credential.
- At the end, `client.Beta.Vaults.Archive` archives the vault.

The archive call takes the vault's ID and an empty params struct:

```go
_, err = client.Beta.Vaults.Archive(ctx, vault.ID, anthropic.BetaVaultArchiveParams{})
if err != nil {
    panic(err)
}
```